Claude in Chrome is a browser extension, available on paid Claude plans, that lets Claude read, click, and navigate websites alongside you. A task can be launched from three places: the side panel in the Chrome browser, Claude Cowork, or Claude Code. The extension lets Claude interact directly with websites on your behalf, and that carries risk. Anthropic's safety classifiers enhance it, but it is still risky, so review the Claude Help Center guidance "Use Claude in Chrome safely" before using it.